**Archive Environment (Claude API, beta)**

Archive Environment is a beta endpoint of the Claude API, called as `POST /v1/environments/{environment_id}/archive`. It archives one environment, chosen by the ID placed in the path. An environment is a resource, either cloud or self-hosted, that is used when creating sessions. Once the call succeeds, that environment is no longer available for starting new sessions, and the response contains the environment as a `BetaEnvironment` object.

```
POST /v1/environments/{environment_id}/archive
```